Opus Growth, an advertising plugin in the Claude marketplace, names many of its tools by platform and action. Its listing includes full create, edit and read sets for five platforms, along with further tools for Google Analytics and LinkedIn Ads:

```
ai_server_create
ai_server_edit
ai_server_read
apple_ads_create
apple_ads_edit
apple_ads_read
business_profile_create
business_profile_edit
business_profile_read
chatgpt_ads_create
chatgpt_ads_edit
chatgpt_ads_read
google_ads_create
google_ads_edit
google_ads_read
google_analytics_create
google_analytics_read
linkedin_ads_create
linkedin_ads_edit
```

AI Server, the first prefix, is Opus Growth's own website hosting.